An investor sits on a startup's board and has a meeting on Thursday. She needs to read the papers, catch up on internal chatter, check competitors and remember what was promised last time. Airtree, a venture capital firm, built a board meeting preparation Skill for Claude Cowork to automate this routine. As Partner Jackie Vullinghs described it to Anthropic, the Skill reads all the board materials in the portfolio company's Google Drive folder and searches Slack for company references and updates. It browses the web for recent competitor news and market developments, and it looks at the public market comparables in the company's competitor set. It then cross-references all of this against the previous board preparation to track what has changed, what commitments were made and what is outstanding.